Aisha produces explainer clips for a language school and asked a freelancer for a Claude agent that creates them. The brief had one line: generate the video. The first result plays fine as a file, but the narration talks about a slide that has not appeared yet, and a title card is missing.

A video creation agent built with Claude has more than one job. It needs to generate video content using tools like FFmpeg, verify that audio dialogue is placed correctly, and check that visual elements appear as expected. The last two jobs are environment inspection: Claude works blindly unless it can observe what its actions produced. Aisha's brief should list all three, and the freelancer can put the verification steps into the system prompt, for example timestamped captions for the dialogue and extracted screenshots for the visuals.